The conversation with HR and the manager still has to happen when an employer uses Anthropic's Employment Counsel Plugin to look over a termination. What the plugin adds, in its README's words, is "a checklist that catches the thing everyone forgot." That checklist is termination review, a skill of the `employment-legal` plugin in Claude for Legal, and the README is explicit that it does not replace the discussion.